**`is_error` and `content` on `mcp_tool_result`**

`mcp_tool_result` is the Messages API block that reports a remote Model Context Protocol tool's output when the beta MCP connector is used. Its `is_error` flag is `false` in the successful call below. Its `content` is an array of `text` blocks, joined by `image` blocks when the request gets images from MCP tools, which takes the `mcp-client-2026-11-21` header.

```json
{
  "type": "mcp_tool_result",
  "tool_use_id": "mcptoolu_014Q35RayjACSWkSj4X2yov1",
  "is_error": false,
  "content": [{ "type": "text", "text": "Hello" }]
}
```